**Should I say "stage 3" or the CRM's label when asking Claude Tag?**

Around the office we just number the stages, so I assumed @Claude would go by our shorthand.

**Answer:** Use the label. Claude Tag, which answers CRM questions in a channel that has the CRM connected, matches the stage names and field names that your CRM uses. Write your request in those same terms. If your CRM calls stage 3 "Proposal", type "Proposal":

```
@Claude list the deals in Proposal.
```

The advice covers fields as well as stages, so when you ask about a particular field on a deal or account, name it the way it appears in the CRM.